# Review comments on a teammate's simulator setup notes

The draft below explains how to test an iOS app with the iOS Simulator pane, the public beta view in Claude Code Desktop on macOS that streams Apple's iOS Simulator.

> 1. Start a session in any folder.
> 2. To change Xcode versions, run `sudo xcode-select -s /Applications/Xcode-26.4.app` and carry on.
> 3. The pane can't be opened by hand.
> 4. Boot a simulator first, because the pane can't start one.

**Step 1.** Be specific: open the **Code** tab and set the app's project as the project folder. Any project that builds for the iOS Simulator works. Add a sample request about running or verifying the app, such as "Build the app and run it in the simulator to check the onboarding flow."

**Step 2.** The command is right, since the pane uses whichever install `xcode-select` points at when several are present. The restart is missing. Readers must quit and reopen Claude Desktop so the pane uses the new selection.

**Step 3.** This is incorrect. After a simulator is attached to the session, or Claude Code detects iOS app work, **iOS Simulator** can be selected in the session's title bar or side panel.

**Step 4.** Booting beforehand is unnecessary. If no device is showing, click **Attach simulator**, or use the arrow next to it to choose a device; a shut-down one boots when picked. Mention also that a Mac lacking Xcode or its simulators sees setup steps in the pane, ticked off as they are completed.